Skill identifiers have no guaranteed fixed shape in the Anthropic Terraform provider, a public beta, since their format and their length may both change over time. The warning covers two String fields of the `anthropic_skill` data source. A configuration may optionally pass the skill's unique identifier in through `skill_id`, and it reads the unique identifier back from `id`, which cannot be set because it is read-only.

```hcl
output "resolved_id" {
  value = data.anthropic_skill.example.id
}
```